Eight dollars per attempt under a 16,384-token turn limit and thirteen under a 64,000-token limit were the USD costs on Anthropic's internal repository tasks, billed as a customer would be with a 5-minute prompt cache. On another workload, a stratified SWE-bench Pro subset, the same two limits gave an equal result of 94 solved out of 100, from one run each on August 26, 2026, not comparable to scores on the 482-problem set. Both output-cap measurements are for Claude Fable 5.1 at its default effort.